Before approving a new drafting tool for her department, a deputy general counsel wrote down three worries: unchecked citations, an accidental waiver of privilege, and a document going out the door without anyone's approval.

The README of the Commercial Counsel plugin, part of Anthropic's claude-for-legal repository, describes a guardrail for each. Citations are tagged by source, so the reader knows which ones came from a research tool and which ones need checking. Privilege markers are applied conservatively "so nothing waives by accident." Consequential actions, which the README names as filing, sending and executing, are gated behind explicit confirmation.

In practice, a lawyer on her team would read the tags to decide which citations to verify, and would have to confirm explicitly before a consequential action went ahead. The outputs remain drafts for attorney review and are not legal conclusions.